# Five Misconceptions About `clear_tool_uses_20250919`

Tool result clearing is the context editing strategy that removes old tool output from a Claude API conversation before Claude receives the prompt. Context editing is in beta and needs the `context-management-2025-06-27` header. The strategy takes five options: `trigger`, `keep`, `clear_at_least`, `exclude_tools` and `clear_tool_inputs`. Each belief below gets something about them wrong.

**"Clearing wipes the whole tool exchange."**
By default only the result goes. Claude's original tool call, including its parameters, remains visible because `clear_tool_inputs` is `false` unless changed. That option decides whether the parameters are cleared together with the results.

**"The biggest results are removed first."**
Age sets the order. The API drops the oldest tool interactions first and preserves the newest. `keep` sets how many recent tool use/result pairs remain, and its default is 3 tool uses.

**"`clear_at_least` clears as much as it can."**
The option works as an all-or-nothing condition. If the stated minimum number of tokens can't be cleared, the API doesn't apply the strategy. The purpose is to help decide whether clearing is worth breaking the prompt cache. No minimum exists by default.

**"Protecting one tool's output means raising `keep`."**
`keep` counts recent pairs. To protect a particular tool, put its name in `exclude_tools`, as in `"exclude_tools": ["web_search"]`. The uses and results of listed tools are never cleared. The option defaults to none, so no tool is excluded until it is named.

**"Aggressive settings can clear any call."**
One category is out of reach. A tool call that the application answered with `status: "running"` is not cleared by any of the five options, and neither are that call's results.